**Q: How long does Claude Desktop on 3P keep the headers from my helper script, and does it wait until they expire to refresh?**

Two integer fields on the `managedMcpServers` entry control this. `headersHelperTtlSec` is the number of seconds that the output of the `headersHelper` script is reused before the script runs again, and it defaults to 300. `headersHelperRefreshBufferSec` makes the refresh happen early: the helper re-runs mid-session that many seconds before the TTL expires. Its default is 60.

```json
"headersHelperTtlSec": 300,
"headersHelperRefreshBufferSec": 60
```

Keep the refresh buffer larger than the helper's typical runtime. If your script usually takes longer than 60 seconds, raise `headersHelperRefreshBufferSec` above that figure.